Priya runs a small online candle shop. She pays for search ads, posts on social media every few days, and wants help from Claude in working out which of these efforts brings in orders. She is looking for something she can attach to Claude for that job.

Supermetrics Marketing Analytics is a plugin in the Claude marketplace made for analyzing and managing ad campaigns and social media. Its listing names four kinds of analytics: PPC (pay-per-click advertising), SEO (search engine optimization), ecommerce and social media. That range matches the mix of paid search, shop sales and social posts that Priya cares about.

To get it, she opens the listing at https://claude.com/marketplace/plugins/supermetrics-connector and selects "Add to Claude", which opens in a new tab.